**Q: I'm less interested in Anthropic's own talks. Did people from other companies have slots at Code with Claude: Extended San Francisco?**

They did. The May 7, 2026 agenda included Caitlin Colgrove of Hex with "Do agents dream of data models?" and Martin DeVido of AutonCorp with "Claude and Sol the trophy tomato." Yikai Zhu and Ajay Arasanipalai of Descript were listed for "Evals for subjective, stateful agents," and Nicolai Ouporov of Fleet AI for "Claude & the self-driving company." The session "Building AI-native: What three founders bet on and what they'd change" listed Varun Anand of Clay, Madhav Jha of Emergent, Shain Noor of CFO Silvia (ProCap Financial) and Lauren Reeder of Sequoia Capital.